Advisor models supply guidance mid-turn to the primary thread of a Claude Managed Agents (beta) session, for instance on planning an approach or reviewing work. The primary thread goes on doing the work itself. An advisor suits a task that one agent should carry out with added judgment at key moments. Three limits apply: only the primary thread can consult it, consultations are billed at the advisor model's rates, and Amazon Bedrock does not have advisor models.